The "Model Context Protocol" module of the Claude Academy course "Claude with Amazon Bedrock" teaches MCP, the abbreviation for Model Context Protocol. Its lessons cover MCP clients, project setup, defining tools with MCP, the server inspector and implementing a client. It goes on to defining resources, accessing resources, defining prompts and using prompts in the client.